The tool search tool is built for Claude API applications whose tool catalogs are large. With it, Claude discovers tools dynamically and loads them on demand. Two dates mark its availability: Anthropic launched the tool search tool in beta on November 24, 2025, and on February 17, 2026 the requirement to send a beta header with it was removed.